"Missing required scopes" begins the message of the `permission_error` that the Compliance API returns when a key lacks the scope a request needs. The `Got:` list shows the scopes that the key holds, and the list that follows shows the scopes that would satisfy the request:

```json
{
  "error": {
    "type": "permission_error",
    "message": "Missing required scopes. Got: ['read:compliance_activities'] Needed one of: ['read:compliance_user_data', 'read:org_audit']"
  }
}
```

Here the key holds `read:compliance_activities`, while the request needs either `read:compliance_user_data` or `read:org_audit`. The fix is to create a key that carries a missing scope and resend.